Before handing over a cookbook publisher's manuscript helper, a developer wants to know which common mistakes to look for in the instructions written for Claude. One line of the draft reads:

```markdown
Read reference\guide.md, then use pypdf, or pdfplumber, or PyMuPDF, or pdf2image.
```

That line contains both anti-patterns that authors of Agent Skills (`SKILL.md` instructions with bundled files for Claude) are told to avoid. The first is Windows-style paths: backslashes cause errors on Unix systems, whereas forward slashes work across all platforms. The second is offering too many options: a string of alternatives is confusing, so multiple approaches should appear only when necessary, and a default with an escape hatch is better. The corrected draft:

```markdown
Read reference/guide.md, then use pdfplumber for text extraction.
For scanned PDFs requiring OCR, use pdf2image with pytesseract instead.
```